**The MCP tunnel stack runs two pods, so a quota of 2 CPUs and 2 GiB should cover it, correct?**

That's one pod short. For a Claude Enterprise MCP tunnel on Kubernetes, two pods run normally, but a rollout adds another. The cluster needs room for three pods, each requesting 1 CPU and 1 GiB of memory, which comes to 3 CPUs and 3 GiB in requests.

While you're checking prerequisites, confirm the tooling too:

| Tool | Version |
| --- | --- |
| `kubectl` | Required |
| Helm | 3.19 or later |
| cosign | 3 or later |
| OpenSSL | 3 |

cosign is what you use to check the signatures and provenance of the release's Helm chart and images before installing or upgrading.